**We had our nightly triage deployment paused for three days. I assumed that turning it back on would fire the three runs we skipped, but nothing happened. Bug?**

That is the intended behavior. A scheduled deployment in Claude Managed Agents (beta, header `managed-agents-2026-04-01`) starts a session on each cron firing, and triggers that fall inside a pause are not backfilled. Unpausing clears the `paused_reason` field and resumes from the next scheduled occurrence, so your triage agent runs at its next normal nightly time and the three skipped nights stay skipped.

The Python SDK call, where `deployment` is your deployment object:

```python
client.beta.deployments.unpause(deployment.id)
```

Over HTTP it is `POST /v1/deployments/{deployment_id}/unpause`. If you want a session immediately, trigger a manual run with `client.beta.deployments.run(deployment.id)`.